**Counting web searches and web fetches in a Messages API call**

When an application needs to know how many web search or web fetch tool requests a Claude Messages API call involved, the response's usage data supplies both numbers. Searches and fetches are tallied separately, and each tally defaults to 0. The containing object may be null, so code should check for that before reading it. Searches appear as `web_search_requests` and fetches as `web_fetch_requests`, both inside the `ServerToolUsage` object at `usage.server_tool_use`.